# Support ticket: a reasoning panel that broke twice on Claude Opus 5.6

**Developer, first message:** Our tutoring app shows Claude's thinking in a side panel. We pointed it at Claude Opus 5.6 on the Claude API, and every call now returns a 400 error. We send `thinking={"type": "enabled", "budget_tokens": 10000}` from the Python SDK.

**Reply:** That setting is extended thinking, the mode with a fixed budget. Claude 4.7 and later models, Claude Opus 5.6 among them, reject `"enabled"` with a 400 error. Remove the budget, send `thinking={"type": "adaptive"}`, and set the depth with `output_config.effort`.

**Developer, second message:** The error is gone, but the panel is blank.

**Reply:** Two causes are possible. First, Claude 4.7 and later models return empty thinking text by default. Set `display` to `"summarized"` and the text appears; any app that shows thinking to users needs that setting on these models. Second, under adaptive thinking Claude Opus 5.6 thinks when the request calls for it, so some responses have no thinking block. Your panel has to allow for that.

**Developer, third message:** Can we find the remaining problems before our users do?

**Reply:** The `/claude-api` command can check what would break without changing files:

```text
/claude-api check what moving off extended thinking changes in this project, as https://platform.claude.com/docs/en/build-with-claude/extended-thinking/migration describes. Don't edit code.
```

When you want the edits made, start the prompt with `/claude-api migrate from extended thinking to adaptive thinking in this project` and point it at the same URL.